**Q: Zoom plugin webhook skeleton, ordinary events: what status codes does it send, and when?**

For events other than `endpoint.url_validation`, the Express `handleWebhook` skeleton in the Zoom plugin's "Meeting + Webhooks + OAuth Refresh Orchestration" guide has two outcomes:

```ts
if (!verifyZoomSignature(req, secret)) {
  return res.status(401).send('invalid_signature');
}

await enqueue(req.body); // durable queue write
return res.status(200).send('ok');
```

`verifyZoomSignature` checks the request's HMAC signature against the webhook secret. When that check fails, the handler answers HTTP 401 with the text `invalid_signature`. When it passes, the event body goes to a durable queue through `enqueue`, a function passed into the handler, and HTTP 200 with `ok` is sent after that write has been awaited.